Two lists count as the priority output of claim charting in Anthropic's litigation-legal plugin. Civil work yields a gap list, while patent work yields a needs-evidence list. Each list follows a step in which claim elements are mapped against one of four kinds of target: an evidence corpus, a chart under review, prior art, or an accused product. The skill that performs this mapping and produces the lists is `/claim-chart`.